**Q: I like the web UI, but I heard that using Claude Code from a browser always means my code runs on Anthropic's servers. True?**

No. Claude Code's Remote Control lets you control Claude from a browser while the code runs on your own machine. It is the option for someone who wants the web UI but wants execution and files to stay local.

You may be thinking of the Cloud execution environment, where code runs on Anthropic-managed VMs or on self-hosted environments that an organization operates. With Remote Control, the browser is only where you send prompts and watch the work. The file edits and commands still take place on your computer.